Two companies were on the corporate development manager's slide, and he was unsure how to tell the tool which one was buying and which one was being bought. He was using the Investment Banking plugin from Anthropic's anthropics/financial-services repository on GitHub.

The plugin's `/merger-model` command, which builds an accretion/dilution merger model, answers this with its argument hint, the short pattern showing what to type after the command name. The hint appears in the header of the command file:

```
---
description: Build an accretion/dilution merger model
argument-hint: "[acquirer] acquiring [target]"
---
```

The acquirer, meaning the buying company, comes first. The word "acquiring" follows, and then the target, meaning the company being bought. For a made-up deal, the manager would type:

```
/merger-model BuyerCo acquiring SellerCo
```

In that line, BuyerCo fills the acquirer slot and SellerCo fills the target slot.